**How to move from client-side to server-side fallback on the Claude API**

Fallback lets another model take over a request that Claude refused. These steps apply to an application that currently relies on the client-side fallback middleware in a Claude SDK and wants server-side fallback instead.

1. **Write down what the middleware does today.** The middleware retries according to its own retry rules. Server-side fallback works through a different mechanism: the application asks for it with the `fallbacks` field in the request. Do not assume that behavior observed under the middleware carries over.

2. **Build the `fallbacks` field to its rules.** The field has rules of its own, and they include how the settings of each attempt resolve. For every setting that the application cares about, work out which value each attempt ends up with.

3. **Revisit fast mode, if the application uses it.** Claude Platform has rules for the speed at which a fallback attempt runs, and it specifies what to set separately for each way of falling back. Because this migration changes the way of falling back, look up the settings for the new path.

4. **Update the response parser.** The contents of a response after a server-side fallback are specified for streaming requests and for non-streaming requests. Check the parser against whichever case the application uses, or both if it uses both.

5. **Fix the conversation history code.** Rules govern what the developer sends back on the turn that follows a server-side fallback. A multi-turn application should be tested for at least one turn beyond the fallback.